A developer at a car rental company has fetched Claude cost rows in Python for a branch budgeting tool. She now needs two things from each row: which cost code it belongs to and how much it cost.

Her `rows` came from `client.beta.organization.analytics.cost.list`, the Usage and Cost Analytics API cost report, grouped by `tags.claude_apps[cost_code]`. That grouping is in beta for eligible Claude Enterprise organizations. The tag value sits in the row's `group`, nested like this:

```json
{ "tags": { "claude_apps": { "cost_code": "CC-4410" } } }
```

The loop falls back to an empty dictionary at each level, and one row in the response is for usage with no value:

```python
for row in rows:
    tags = row.group.tags or {}
    cost_code = tags.get("claude_apps", {}).get("cost_code")
    print(f"{cost_code}: {row.cost.amount} cents")
```

`row.cost.amount` is in cents, so her tool converts it before displaying dollars.